A data team manager is planning a Claude Code plugin and keeps asking whether one of its shortcuts should stay a short prompt or tie together several of the plugin's parts. The job she has in mind runs a script, needs an expert review and ends in a fixed report layout.

The command-development skill of the plugin-dev plugin calls the larger design a multi-component workflow: a slash command that combines agents, skills and scripts. It lists four situations for using one. The first is a complex multi-step workflow. The second is work that leverages multiple plugin capabilities. The third is work that requires specialized analysis, and the fourth is work that needs structured outputs. Her job has several steps, draws on more than one plugin capability, calls for specialized review and must finish in a set format, so it matches all four.